An organization owner at a chain of climbing gyms wants a read-only credential for a security check of the company's Claude Enterprise setup. She finds she cannot select the audit permission herself, and she also hopes one key will cover the sister company that sells equipment.

The permission is `read:org_audit`, a scope for Enterprise Admin API keys that is read-only and meant for security audits. Only the primary owner can create a key with it. An organization owner is limited to Compliance API scopes on a key for their own organization, so she has to ask the primary owner.

Reach is the second limit. The gyms and the equipment business are linked organizations under one parent organization, yet a new key with `read:org_audit` reaches only the organization it is created in. She asks for the key to be created in the gyms' organization and plans the sister company's check separately.